**Q: I'm reading through how the CoCounsel Legal plugin works. Once research has been started, does Claude check on it right away?**

Not immediately. The `cocounsel-legal:deep-research` skill tells Claude to wait about 10 seconds before the first status check, because the server is still setting up. The sequence runs this way: `legal_research_start_deep_research`, the MCP tool that starts a Westlaw Deep Research run, returns a `conversation_id` and an initial `status`. Claude saves the `conversation_id` for subsequent calls. After the roughly 10-second wait, the next step is to call check_deep_research_status with that `conversation_id`.